Rick Dakan (Ringling College of Art and Design) and Joseph Feller (University College Cork) wrote the AI Fluency Framework Practical Summary Document, which supplied part of the base content for a Claude Academy course aimed at pK–12 teachers and staff. That course carries the CC BY-NC-SA 4.0 license and a 2026 Anthropic copyright. Its title is "AI Fluency for pK–12 educators."